**Batch scripts in Binder Gauntlet's Route B on Slurm**

In Binder Gauntlet's Route B on Slurm, a GPU step of binder design is a short batch script. The Claude Code session writes it under `jobs/` and submits it with `sbatch --wait`, so the command returns when the step ends. The script names the partition, `--gres=gpu:<n>`, `--cpus-per-task`, `--mem`, `--time` and whatever account or QoS options the site requires. Its first line activates the environment, and its log is written beside it. Users should check the `--gres` spelling and the time format that their site expects.